**Letting unattended Claude Code runs use `mv`**

A headless, background or scheduled run that calls `mv` in accept edits mode has needed explicit permission since December 8, 2026. On that date Claude Code 2.1.340 made the mode ask ahead of each `mv`, not just some of them. Runs of those three kinds get the permission from an allow rule, for example `Bash(mv *)`.